# Version notes: what older Claude Code releases did differently with saving, rewinding, and warnings

When a teammate on an older Claude Code build reports lost history or an unseen warning, compare their version with these four thresholds.

| Version | Behavior before it |
| :- | :- |
| v2.1.217 | Failing transcript writes were dropped without a warning. |
| v2.1.260 | `/rewind` silently skipped files whose backups were missing. |
| v2.1.305 | Startup warnings in interactive sessions could be on stderr. |
| v2.1.337 | An interactive session started inside another session wasn't saved. |

**Transcript writes.** Before v2.1.217, the first sign of trouble was a later `--resume` that lacked recent messages. Claude Code now shows `Transcript writes are failing`, which goes away by itself at the next successful write. Messages sent while it was on screen may still be missing on resume.

**Code restores.** Before v2.1.260, a rewind with missing backups appeared to succeed even though those files were skipped. A restore that fails on at least one file and restores none now reports `No files were restored`.

**Startup warnings.** In non-interactive mode with text output, outside a background session, stderr is where startup warnings go. Before v2.1.305, it was also a place to look in interactive sessions, including for the permission-rule warnings that now appear as rows below the startup banner.

**Nested sessions.** Before v2.1.337, starting an interactive session from within another one left the inner session unsaved. A nested interactive session can still go unsaved when the outer session has saving turned off, in which case it can show a notice about an inherited `CLAUDE_CODE_CHILD_SESSION` marker.